**Giving an agent team teammate task tracking on any model**

Starting Claude Code with `claude --allowedTools TaskCreate` opts your own session in to task tracking, yet that flag doesn't carry over to a teammate running in a split pane, because such a teammate is its own Claude Code process and inherits only your `--tools` list and deny rules for this purpose. To give it task tracking on any model, name the tools in `--tools`, which restricts the built-in tools to those listed. Leave one out of that list, or put it in a deny rule, and the split-pane teammate goes without that tool.